# Teaching Claude by demonstration

Traditional prompt engineering asks a person to describe a task in words and then revise the text when the AI misunderstands. Anthropic's May 13, 2026 guide to computer and browser use, written for the Claude 4.6 family (Opus 4.6, Sonnet 4.6, Haiku 4.5) and Claude Opus 4.7, describes an inversion that it calls "show, don't tell". A person performs the task while the system records screenshots, actions, and optionally voice narration at each step. That demonstration is later replayed as context when Claude executes the same workflow. Anthropic uses the pattern internally in Claude in Chrome under the name "Teach Mode".

According to Anthropic, the approach brings two benefits. Workflows that Claude can mostly handle but occasionally gets wrong become more reliable, and workflows that it cannot complete from a text prompt alone become possible. Anthropic also says the idea is straightforward to implement and adapts well to browser and desktop environments.

Playback is not strict replay. Claude receives the full demonstration and treats it as a guide while reasoning about the live environment. When a button has moved or a menu has been reorganized, Claude can find the equivalent element instead of blindly clicking the recorded coordinates.

The fundamental unit of a recording is the "workflow step", one captured action. In Anthropic's example data model a step has an action type (click, type, navigate, scroll, or select), a human-readable description, and a timestamp. It may also carry a CSS or XPath selector, coordinates, a URL, a base64-encoded screenshot, viewport dimensions, a speech transcript, and a typed value. A saved workflow groups the steps with an ID, a name, a creation value, a usage count, and optionally an AI-generated description and a start URL.